**`Shift+Tab` on a running teammate**

`Shift+Tab` cycles the permission mode of a running teammate in a Claude Code agent team. For a split-pane teammate, press it in that teammate's pane. For an in-process teammate, press it while viewing the teammate's session; the teammate checks its mode when it starts its next turn. An in-process teammate can still end up running in the mode of the lead, the main session that coordinates the team. Agent teams are experimental and require `CLAUDE_CODE_EXPERIMENTAL_AGENT_TEAMS=1`.